# Worked example: one idle session, two deliveries

Suppose a Claude Managed Agents session finishes a turn and waits for the next message. An HTTPS endpoint subscribed to `session.status_idled` webhooks receives this body from Anthropic:

```json
{
  "type": "event",
  "id": "whe_9d5c1f7e...",
  "created_at": "2026-03-18T14:05:22Z",
  "data": {
    "type": "session.status_idled",
    "id": "session_01XYZ...",
    "session_id": "session_01XYZ...",
    "organization_id": "8a3d2f1e-...",
    "workspace_id": "c7b0e4d9-..."
  }
}
```

The outer object, called the envelope, has four members: `type`, which reads `"event"`; `id`, which identifies the event; `created_at`, a timestamp; and `data`, a nested object. Two kinds of identifier are visible, and their prefixes tell them apart. The value starting with `whe_` names the event, and the value starting with `session_` in `data.session_id` names the session that the event concerns.

Now suppose Anthropic retries the delivery some time later. The values compare as follows.

| Value | First attempt | Retry |
|---|---|---|
| Top-level `id` | `whe_9d5c1f7e...` | unchanged |
| `webhook-id` header | `whe_9d5c1f7e...` | unchanged |
| `created_at` | `2026-03-18T14:05:22Z` | still the moment the event occurred |
| `webhook-timestamp` header | clock for the first attempt | clock for the retry |

The first two rows match each other because the `webhook-id` header and the body's top-level `id` carry one and the same value. They also match across columns, since that ID is assigned to the event rather than to an individual delivery. The last two rows answer different questions: `created_at` records when the session went idle, and `webhook-timestamp` records the delivery attempt.

A receiver that stored `whe_9d5c1f7e...` after the first request finds it again on the second and skips the work. A receiver that treated the timestamp header as its key would be keying on the attempt, so it could process the same idle event twice.